**Test plan: an internal tool that edits Claude Tag credentials**

The tool sends `POST /credentials/{credential_id}` under a Bundle's URL in the Claude Tag API, which is in beta and limited to Claude Enterprise organizations. Each row is one test.

| # | Update sent | Expected result |
| --- | --- | --- |
| 1 | `display_name` only | Name replaced; omitted fields kept |
| 2 | Old hosts plus a new one, no `auth` | `400`, `credential_auth_required` |
| 3 | Old hosts plus a new one, with the secret | All hosts stored |
| 4 | Only the new host, with the secret | Old hosts gone |
| 5 | New `scope` on `gcp_service_account_key`, no `key` | `400`, `credential_auth_required` |
| 6 | New `token_endpoint` and `private_key` on `oauth2_jwt_bearer` | Endpoint and key replaced; other `auth` fields kept |
| 7 | `bearer` with one of its two headers | Only that header remains |
| 8 | Same hosts and prefixes as another editable credential, reordered | `409` |
| 9 | A host that a read-only credential covers, different paths | `409` |

**Rules behind the rows**

- *2 to 4:* a sent `allowed_hosts` or `path_prefixes` overwrites the entire list, and matching new requests requires the secret.
- *5 and 6:* changing an `auth` setting requires the secret, which replaces the stored one. These two types alter only the fields sent, and `null` resets an optional field.
- *7:* `bearer` and `basic` swap the whole `auth` object. Send `headers` with every header and value, or `username` and `password`.
- *8 and 9:* both conflicts arise within one Bundle, on add as well as update. A read-only credential is one that this API can read but not change.

Every `auth` must include the existing `type`. The tool offers no type change, since that takes a delete and a new credential.